`AsyncAnthropicVertex` is the client that runs the anthropics/commerce-agents `ShoppingAgent` on GCP Vertex AI. The repository's deployment guide installs it with `pip install "anthropic[vertex]"` and authenticates with Application Default Credentials. The client takes a `project_id` and `region="global"`, and the config sets `memory_model` to `claude-haiku-4-5@20251001`.

```python
from pathlib import Path

from anthropic import AsyncAnthropicVertex
from shopping_agent import ShoppingAgentConfig
from shopping_agent_runtime import ShoppingAgent

common = dict(backend=your_backend, skills_dir=Path("shopping-agent/skills"))

agent = ShoppingAgent(
    **common,
    config=ShoppingAgentConfig(memory_model="claude-haiku-4-5@20251001"),
    client=AsyncAnthropicVertex(project_id="your-project", region="global"),
)
```